**Q: Quick check: Zoom's OAuth authorize and token URLs both live on zoom.us under /oauth, right?**

Yes, going by the Team Chat 5-Minute Preflight Runbook in the partner-built Zoom plugin (GitHub repository anthropics/knowledge-work-plugins). It lists these two endpoints:

- Authorize URL: `https://zoom.us/oauth/authorize`
- Token URL: `https://zoom.us/oauth/token`

Confirming them is the runbook's second step, right after confirming whether the integration is the user type (Team Chat API) or the bot type (Chatbot API). The token URL appears again in the runbook's decision tree, where a 404 on the bot token is a cue to check the token URL first and the proxy path after that.